An events coordinator at a furniture company needs a promotional graphic for a trade show. He isn't a designer, he doesn't know where the right product photos are kept, and the marketing team wants everything built from layouts it has already signed off on. The company stores its brand material in Frontify.

The Frontify plugin, listed in the Claude marketplace, covers both parts of his problem. According to its listing, users ask in plain language to search brand guidelines, assets and templates. He can type an ordinary request in Claude, such as asking for the trade show templates or the current product photos.

The listing also says the plugin can generate on-brand creative from approved templates. Because the starting point is a template that has been approved, the graphic he asks for is built on a layout his marketing team already accepts.